**Q: I assumed I'd send a PATCH or PUT to change an existing memory store in Claude Managed Agents on Amazon Bedrock. Is that right?**

No, the update call uses POST. In the beta Amazon Bedrock Memory Stores API, one path addresses a single memory store, and the method selects the operation:

```
GET    /anthropic/v1/memory_stores/{memory_store_id}
POST   /anthropic/v1/memory_stores/{memory_store_id}
DELETE /anthropic/v1/memory_stores/{memory_store_id}
```

GET retrieves the store, POST updates it and DELETE deletes it. Take care to include `{memory_store_id}` when updating, since a POST to the shorter path `/anthropic/v1/memory_stores` is the call that creates a new store.